**Practice problems: diagnosing Okta federation with the Claude API**

These exercises concern Workload Identity Federation, in which a workload swaps an Okta-issued token for an Anthropic access token. The federation issuer names the token's signer, and the federation rule's `match` block filters the tokens.

**Problem 1.** An exchange fails with HTTP `401`, type `authentication_error`, message `Authentication failed`. What is the first step?

*Answer.* The response does not reveal the cause. Open the authentication history page in the Claude Console (`platform.claude.com/keys/workload-identity?tab=history`), which lists the deny reason.

**Problem 2.** The issuer was registered with `"issuer_url": "https://acme.okta.com"`. What is wrong?

*Answer.* The URL lacks the `/oauth2/<auth-server-id>` path of a custom authorization server, as in `https://acme.okta.com/oauth2/aus1a2b3c4d5e6f7g8h9`. An `issuer_url` mismatch is the most frequent Okta-side reason for failure. The Okta org authorization server is not usable, because Okta publishes no signing keys for the tokens it issues directly.

**Problem 3.** While debugging, an engineer deletes `subject_prefix` from the rule and leaves it out. What risk follows?

*Answer.* Service apps on one Okta authorization server share an issuer, so the rule now accepts all of them. Any team that can register a service app on that server could get a federated Anthropic token.

**Problem 4.** Which value belongs in the rule's `audience` field, and what does it accomplish?

*Answer.* It should be the audience configured on the Okta authorization server, `https://api.anthropic.com`. With that value pinned in `match`, Anthropic rejects tokens issued for a different audience.